Yuki has inherited a repository full of automated tests and a Qase project full of written test cases. Many describe the same checks under different names, and nothing connects one to the other. Matching them by hand would take days, yet she does not want test files edited on a guess.

The `linking-test-cases` component of the Quality Supervisor plugin, listed in the Claude marketplace, links a repository's autotests (automated tests) to Qase test cases by meaning. According to the listing, it first proposes a mapping for confirmation. It then writes the confirmed case IDs into the test code, in each Qase reporter's own syntax. The order matters for Yuki: she reviews the proposed pairs, and the IDs that go into her code are the confirmed ones. Because the match is by meaning, it suits her problem of differently named tests and cases.